Laura's parser fails on its first run. She assumed the list of dreams would arrive as a bare JSON array and tried to loop over the top level of the response.

The Claude API's beta List Dreams endpoint, `GET /v1/dreams`, returns an object with two keys. `data` is an array of `BetaDream` objects, the dreams on the current page, ordered newest first. `next_page` is either a cursor string for the following page or `null` when there are no more pages. With each dream trimmed to three of its fields, the shape is:

```json
{
  "data": [
    {"id": "id", "status": "pending", "type": "dream"}
  ],
  "next_page": "next_page"
}
```

Laura should iterate over `data`, then send `next_page` as the `page` parameter to continue.